Say an agent creates a scratch file and starts a process while working. If Anthropic runs the sandbox, as in a cloud environment, the sandbox's files and state are on Anthropic's side. To keep files and processes on your own worker instead, use the self-hosted sandbox option of Claude Managed Agents (beta). Expect skills, memory stores, tool results, and the conversation history to reach Anthropic regardless.